**Four mistaken beliefs about Linked billing requests**

Linked billing is a beta feature of Claude Platform OAuth. A customer links their Claude organization to your OAuth app, and your back end then uses the `billing_policy` field to say whether you or the customer pays for a Claude API request.

**"A linked customer can pay for anything that I send."** Message Batches are an exception. They can't charge a linked customer, so an app should send each request in a batch as its own expense. Anthropic bills those requests to the app's organization as usual. An organization that Anthropic has limited to billing customers can't use Message Batches.

**"Paying for a batch request myself takes a special setting."** An explicit setting is available but optional. You can set `bill_to` to `self`, or you can send the batch request with no `billing_policy` at all. Both make your organization the payer.

**"Since batches reject a customer mark, token counting must reject it too."** The token counting endpoint, `/v1/messages/count_tokens`, is more lenient. You can count tokens with `billing_policy` still in the request, on the condition that the request carries the `user-profiles-billing-2026-10-01` beta header. No cleanup step is needed.

**"The header names the customer or sets the payer."** A beta header has a different job. On the Claude API, beta headers give developers access to experimental features and new model capabilities ahead of their arrival in the standard API, and `user-profiles-billing-2026-10-01` does that for Linked billing. The customer is represented by a user profile, a record in your organization.